Eight Canva-bound calendar rows at the default of 3 candidate designs each make 24 designs, and at about 5 API calls per design (autofill, export and polling) that comes to roughly 120 calls. This worked example, set against a stated Canva limit of 100 requests per minute, illustrates the estimate a business owner sees before the first campaign stage starts. The estimate is called the generation budget, and it belongs to the canva-creator skill in Anthropic's small-business plugin.